Yuki's online grocery company sets measurable targets for every team each period, yet her product plan is a plain feature list. Her director asks which project moves which number, and she can't point to an answer.

An OKR-aligned roadmap, as described by the roadmap-update skill in Anthropic's Product Management plugin, maps roadmap items directly to Objectives and Key Results. It starts with the team's OKRs for the period. Under each Key Result, it lists the initiatives that will move that metric, and it includes the expected impact of each initiative on the Key Result. According to the skill, this creates clear accountability between what a team builds and what it measures. The skill recommends the format for organizations that run on OKRs, like Yuki's, and calls it good for ensuring every initiative has a clear "why" tied to measurable outcomes.